Type, a plugin for Claude tied to a shared team workspace of the same name, lets users search their team's discussions and catch up on decisions, with links back to the original threads. Its Claude marketplace listing also says users can bring together data from connected tools, and it names campaign analysis and weekly business reviews as uses for that data.